**Publishing again to update a skill or plugin**

Publishing is what delivers a member's skill or plugin to a Claude Team or Enterprise organization, and that holds for updates too. Once the item has been published with **Publish to org** and added for everyone by an Owner, the member's later edits don't reach everyone on their own. The member has to publish again before the whole organization receives those changes.